Thirty days after launch, a ferry operator's timetable chatbot stops answering. Nothing was deployed, yet every Claude API call now comes back with status 401 and the type `authentication_error`. The developer looks for a way to switch the credential back on.

The bot's Developer API key was created with the 30 days preset and has expired. Requests made with an expired key return a 401 `authentication_error`. An expired key can't be turned back on; it can only be deleted.

Access returns with a new key. The developer creates one on the API keys page of the Claude Console (`platform.claude.com/keys/api-keys`) and puts it in the `ANTHROPIC_API_KEY` environment variable, which the Python SDK reads:

```python
client = Anthropic()  # reads ANTHROPIC_API_KEY
```

The old key can then be deleted.